**Testers say my assistant "stutters": it starts an answer, then starts it over. It only happens on turns that got refused and switched models. Did I break my streaming code?**

Probably not. This is expected with Resumable Messages, a beta feature of the Claude API (header `resumption-2026-10-08`). The model taking over a refused turn can't see the refusing model's text unless a tool result comes after it. Text without a later tool result therefore shows up before the `fallback` block, the marker of the handover, and the new model begins it afresh after that block. Rendering everything shows both. Fix it in the interface by hiding the first copy. Don't delete that copy from `messages`, since complete blocks must be sent back as you received them.